**The Starburst plugin for Claude: purpose, tool and controls**

Starburst is a plugin listed in the Claude marketplace on claude.com. Its listing summarizes the purpose in one line: "Securely retrieve data from your federated data sources." Federated data sources are separate stores of data that can be reached through a common point of access. Claude reaches them through the Starburst MCP server. An MCP (Model Context Protocol) server is a program that offers tools Claude can call.

What this server offers is a SQL tool that the listing describes as secure and read-only. SQL is the standard language for querying structured data, and a read-only tool is one that retrieves data without changing it. Under its Tools heading, the marketplace listing names a single entry, `readOnlyQuery`.

The listing credits the server with three kinds of work across Starburst catalogs, the groupings through which data is reached in Starburst:

- **Governed data discovery**, or finding out what data is available under the rules that control access to it.
- **Lightweight sampling**, or looking at a small portion of a dataset.
- **Execution of analytical queries**, or running SQL that answers a question about the data.

All three come with conditions attached. According to the listing, the server carries out this work while enforcing existing permissions, timeouts and result-size limits. Permissions determine which data may be read, timeouts bound how long a query may run, and result-size limits cap how much data a query returns.